Values such as `T0123ABCD` and `C0456EFGH` are Slack's own identifiers: a workspace identifier starts with `T`, and a channel identifier starts with `C` or `G`. On its Claude Tag resource `anthropic_beta_claude_tag_slack_channel`, the Anthropic Terraform provider, a public beta, reports such a pair for the channel under another workspace as the strings `workspace_id` and `channel_id`. Both are read-only, as is the `slack` attribute that contains them, which sits under `sources.reply_mode.slack_grid_channel`.